**Q: Now that the Claude Code SDK has been renamed, I assumed its docs moved out of the Claude Code docs entirely. Where should I be reading?**

They didn't move out. Documentation for the Claude Agent SDK, the renamed Claude Code SDK, is still part of the Claude Code docs. What changed is the organization: the material now sits in its own dedicated Agent SDK section. So open the Claude Code docs and go to the Agent SDK section. Useful starting points include the Agent SDK Overview for available features, the TypeScript SDK Reference for detailed API documentation, and the Python SDK Reference for Python-specific details.